To forecast context use, the developer of a ski-resort operations agent wrote a formula: ten assistant turns equal ten pieces of reasoning. The numbers drift whenever the agent checks snow depth, lift status and staffing before giving one answer.

The formula treats a turn and a block as the same unit, and on the Claude API they are not. A single assistant conversation turn might include multiple content blocks, for example when tools are used. It might also include multiple `thinking` blocks, for example with interleaved thinking.

This matters when configuring thinking block clearing, the `clear_thinking_20251015` strategy that manages thinking from earlier assistant turns. One earlier turn may hold several thinking blocks, so the forecast should loop over the blocks in each turn instead of assuming one. The strategy is part of context editing, a beta feature that requires the `context-management-2025-06-27` header.